Claude Sonnet 5.6 has a two-step path to less thinking. The first step is to try `low` effort, since effort guides thinking depth in the Claude API. If the model still thinks more than the application wants, the second step is to add the thinking-reduction prompt that was tested specifically on Claude Sonnet 5.6.